Motley AI lets users build documents as well as ask questions. A document made with this Claude marketplace plugin can contain three kinds of content: text, tables and charts. According to the plugin's listing, these documents run on live data and stay up to date. Motley works from the data sources that the user's organization has connected.